A bookkeeper at a landscaping company spends her Fridays copying figures from one desktop program into another. She wonders whether Claude could look at her screen and do the work in those programs itself.

The feature meant for that kind of work is computer use, which Anthropic announced on November 20, 2026 as a gradually rolling beta for Claude Team and Enterprise plans. Once an Owner or Primary Owner turns it on for the organization, Claude takes screenshots and works in the apps that each member approves. This happens in Claude Desktop, on Mac or Windows.

For the bookkeeper, the approval is her own step: she approves the apps Claude works in. Anthropic warns that no sandbox separates Claude from those apps, and that what appears on screen could lead Claude to take unintended actions.